Tomasz wrote a script that matches outside guests across meeting records, and it crashed on a record about a consultant who had dialed in by phone. The script assumed every record names a guest.

His data comes from the Claude API's compliance activity feed, `GET /v1/compliance/activities`. A `meeting_assistant_updated` activity can record that the Claude Meetings assistant was told whether to treat an external guest as a colleague in the meeting. Its `trusted_guest_id` field holds that guest's tagged ID, the same one that appears on `meeting_trusted_guest_added`, so the two activity types can be joined on it.

Two conditions limit the field. It is set only when `action` is `guest_trusted` or `guest_trust_removed`. Even then, it is absent for a guest with no lasting ID, such as someone who joined by phone. Tomasz should check `action` first and accept a missing `trusted_guest_id` as valid.